No restart stands between writing a rule and seeing it work: the rule applies on the very next tool use. This holds because the hooks that check rules are already loaded, and they read the `.local.md` rule files dynamically. The plugin that handles its rules this way is hookify, from Anthropic's claude-plugins-official repository on GitHub.